**Two routes for Safety Cases on Claude Platform**

Under Enterprise Frontier Safeguards (beta), Safety Cases for a Claude Platform workspace can go to a bucket, provided that the bucket can receive Transcripts and Safety Cases. Without such a bucket selected, the team receives them only when its organization has access to the Safety Cases API. Claude Platform leaves that selection up to you, whereas on Claude Platform on AWS you make it as part of setup. In the Claude Console, the selection is labeled **Safety Case and Transcript storage**.